**Q: Can ChatPlace handle my Instagram DMs and sales while I'm offline? What can it read and do?**

That is the job of AI Agent, ChatPlace's second product alongside its content agent Virale. Anthropic's case study says AI Agent handles Instagram DMs and comments in the creator's documented voice, and it reads text, voice messages, images, videos and forwarded content. On the sales side, it qualifies leads against the creator's actual products and pricing, re-engages conversations that go quiet, books meetings in Google Calendar, passes lead data into CRMs (customer relationship management systems) and processes payments. The full sales loop closes without the creator needing to be online.